How does a company send approved customers' Claude traffic when zero data retention (ZDR) might cover an entire AWS account? It asks its account team. That is the guidance on Amazon Bedrock for companies whose customers apply to Anthropic directly for ZDR. Such a company needs linked AWS accounts too, and it should know beforehand that it has no way to unlink them on its own.